**We're evaluating workload identity products and want Claude API access to keep working whichever we pick. What should we ask each vendor?**

Ask whether the product is SPIFFE-conformant and emits OIDC-compatible JWT-SVIDs, meaning SPIFFE identities issued as signed JWTs. That is Anthropic's condition for federating with a SPIFFE implementation through Workload Identity Federation.

SPIFFE is the CNCF standard for issuing identity to workloads. SPIRE is its open-source reference implementation, and several commercial products issue SPIFFE-conformant identities too. Anthropic federates with either kind when the condition is met. Confirm as well that the product can populate the `iss` and `iat` claims, which Anthropic requires. The SPIFFE project site lists commercial software that implements SPIFFE.